An operations team requires a person to sign off before its agent restarts a production service. For convenience, someone left the Claude API key in a config file that the agent can read from its sandbox. The agent runs on Claude Managed Agents, where `restart_service` is a custom tool with the `always_ask` permission policy, executed by the SDK's session tool runner (Python, TypeScript, Go).

That file undermines the sign-off. An approval is a `user.tool_confirmation` event, and the runner acts on a call's first confirmation, whoever sent it. An agent that can reach API credentials can therefore approve its own call, and a human's later answer would not be the first one. The remedy is to keep API credentials out of the agent's reach, so this team removes the key from anything the agent can read.